# Terminal host processes in Claude Code background sessions

A background session in Claude Code has a terminal, and that terminal runs inside a host process managed by the background service. The service holds a connection to each host process. A particular failure arises when the host process dies but the service still holds its connection: the session can no longer be reached. Claude Code calls this error "terminal host process died". The failure affects the terminal only in the sense that matters most to you, because the session's conversation remains saved.

Detection on Linux and WSL works by polling. Every few seconds the background service checks each host process. If a process has exited while its connection to the service never closed, the service marks the session failed. Agent view, which lists sessions as rows, then gives the reason on the affected row:

```text
terminal host process died — press Enter to restart
```

Recovery follows the text of that message. Pressing `Enter` on the failed row restarts the session on a fresh host process, and the saved conversation resumes. Rows that run a shell command are the exception and can't be restarted this way.

The error was harder to recognize in earlier releases. Before v2.1.247, a dead host process could pass every liveness check the background service ran. Opening the session left `opening… · esc to cancel` on screen indefinitely, and `claude attach <id>` waited without reporting any error.